Can a developer using `claude-mythos-preview` get an answer that follows a schema? Yes, and the same holds for the Mythos IDs `claude-mythos-5`, `claude-mythos-5-1` and `claude-mythos-5-2`. Three Fable IDs also qualify: `claude-fable-5`, `claude-fable-5-1` and `claude-fable-5-2`. Each of these seven models supports the Claude Platform feature for schema-following responses, which is named structured outputs.